**`tools.memory_toolset_20261030.default_config` defaults**

`tools.memory_toolset_20261030.default_config` holds the default configuration for all memory tools in `anthropic_beta_bedrock_agent`, the Anthropic Terraform provider's resource for a Managed Agents agent on Amazon Bedrock. Its defaults are `enabled` true and `permission_policy` `always_allow`. Removing the block from the configuration keeps the current value, but editing or moving the list entry can reset it. The code below spells out the default values.

```terraform
default_config = {
  enabled           = true
  permission_policy = { always_allow = {} }
}
```